**Readiness briefing: starting a Zoom Video SDK app for macOS**

*Who this is for.* Teams planning a custom macOS desktop video experience on Zoom's Video SDK can draw on the macOS Video SDK skill in the Zoom plugin for Claude. The plugin is partner-built and lives in the anthropics/knowledge-work-plugins GitHub repository, and the skill's overview file is `skills/video-sdk/macos/macos.md`. Besides custom desktop video, the skill is meant for integrating session controls with native app architectures and for managing richer desktop scenarios that involve devices, windowing and rendering.

*What must exist first.* The skill names three prerequisites:

- An Xcode macOS app setup that includes the SDK frameworks.
- A token backend service.
- Permissions for audio, video and screen, along with entitlement checks.

*What the skill asks developers to watch.* Two important notes accompany the prerequisites. The first concerns design: "Keep app-level session state management explicit." The second concerns verification: "Validate entitlement and privacy prompts on clean machines."

The second note connects to the third prerequisite. Entitlements appear in both, first as checks that have to be covered alongside the audio, video and screen permissions, and again as prompts to be validated. The skill specifies where that validation should happen, namely on clean machines. The first note sits closest to the skill's purpose of tying session controls into a native architecture, and it places explicit handling of session state at the level of the app.

*Where the skill points for detail.* It links Zoom's documentation at https://developers.zoom.us/docs/video-sdk/macos/ and the API reference at https://marketplacefront.zoom.us/sdk/custom/macos/annotated.html.